**Q: I'm seeing Zoom API timestamps both with and without a trailing Z. Do they mean the same thing?**

No. The API Architecture guide in the Zoom plugin's rest-api skill (a partner-built plugin in anthropics/knowledge-work-plugins) describes two ISO 8601 variants. A value shaped like `yyyy-MM-ddTHH:mm:ssZ`, such as `2025-03-15T10:00:00Z`, is UTC. Drop the Z, as in `yyyy-MM-ddTHH:mm:ss` or `2025-03-15T10:00:00`, and it becomes local time, which Zoom reads according to the `timezone` field. You can't assume either form works everywhere: some Zoom Report APIs take only the UTC format, so the guide says to always look up the accepted format in the endpoint reference.

**Q: When I schedule a meeting through the Zoom REST API, I have to convert the start time to UTC myself first, correct?**

You can, but it isn't required. The guide shows two ways to set the time in the request body. One sends local time and names the zone:

```json
{
  "topic": "Team Meeting",
  "type": 2,
  "start_time": "2025-03-15T10:00:00",
  "timezone": "America/Los_Angeles",
  "duration": 60
}
```

The other sends UTC with the Z suffix and leaves `timezone` out:

```json
{
  "topic": "Team Meeting",
  "type": 2,
  "start_time": "2025-03-15T17:00:00Z",
  "duration": 60
}
```

Both bodies carry the same `topic`, `type` and `duration`. The only differences are the form of `start_time` and whether a `timezone` field goes with it.

**Q: Listing my Zoom recordings for January. Full timestamps in the query, or just dates?**

Just dates. The recordings list is one of the Zoom REST API endpoints whose parameters are date-only, written as `YYYY-MM-DD` with no time portion. For January 2025 the call looks like this:

```bash
GET /v2/users/me/recordings?from=2025-01-01&to=2025-01-31
```

Here `from` and `to` mark the range. The Zoom plugin's guide names the recordings list only as an example of endpoints that use this format. It differs from a meeting's `start_time`, which is a full ISO 8601 date and time.

**Q: I got a `download_url` for a Zoom recording and figured I could just fetch it like any public link. What am I missing?**

Authentication. Zoom generates these `download_url` values dynamically, whether they arrive in an API response or a webhook payload, and they require credentials. The recommended method is to send a Bearer access token in the Authorization header:

```bash
curl -L -H "Authorization: Bearer ACCESS_TOKEN" \
  "https://zoom.us/rec/archive/download/xyz"
```

If a webhook triggered the download, there is a second option: take the `download_access_token` from the webhook payload and send that as the Bearer token.

```bash
curl -L -H "Authorization: Bearer DOWNLOAD_ACCESS_TOKEN" \
  "https://zoom.us/rec/archive/download/xyz"
```

**Q: My understanding is that Zoom recording links can redirect, and that Node's fetch and Python's requests handle that without extra setup. True?**

Yes on both counts. A Zoom recording download URL may answer with an HTTP 301 or 302, so your client always has to follow redirects. Node.js `fetch` and Python `requests` both do so by default, though the Zoom plugin's examples state it explicitly anyway, with `redirect: 'follow'` and `allow_redirects=True`. The curl examples pass `-L` for the same purpose. The explicit Node.js form is:

```javascript
const response = await fetch(downloadUrl, {
  headers: { 'Authorization': `Bearer ${accessToken}` },
  redirect: 'follow'
});
```

**Q: I'm fairly new to this. Could you show me how to actually save a Zoom recording to disk in Python? A colleague uses Node, so that would help too.**

The Zoom plugin's API Architecture guide streams the response in Python and writes it to a file in chunks of 8192 bytes:

```python
import requests

response = requests.get(
    download_url,
    headers={'Authorization': f'Bearer {access_token}'},
    allow_redirects=True,
    stream=True
)

with open('recording.mp4', 'wb') as f:
    for chunk in response.iter_content(chunk_size=8192):
        f.write(chunk)
```

Its Node.js example takes another route. It calls `fetch` with the Bearer header and `redirect: 'follow'`, then reads the body into a buffer:

```javascript
const response = await fetch(downloadUrl, {
  headers: { 'Authorization': `Bearer ${accessToken}` },
  redirect: 'follow'
});

const fileBuffer = await response.arrayBuffer();
```

Each version sends your access token and follows redirects.

**Q: A user created a meeting with their personal meeting number, and the Zoom API handed back a different ID. I should use that new ID for later calls, shouldn't I?**

Not for these meetings. That personal number is the Personal Meeting ID, or PMI, and Zoom lets users create meetings with it. When they do, the API response does contain a unique meeting ID, but webhook events go on referring to the PMI. The Zoom plugin's guide says that for PMI-based meetings, the ID you pass to API endpoints is the PMI. So expect the ID in the creation response and the ID in your webhook events to differ.

**Q: Our Zoom app was installed by one person, but it needs to reach another employee's resources. Am I right that the other employee has to allow that first?**

That's right. Zoom does let some users act on behalf of others, namely users who have Schedule Privilege or role-based access. The condition for apps is separate: once your app accesses resources belonging to someone other than the user who installed it, that person must have authorized shared access permissions. In your case, the second employee is the one whose authorization is needed, and without it the Zoom API returns a 403 error.

**Q: Getting a 403 from Zoom about a "targeted resource." Cause and fix?**

That error means shared access hasn't been granted. It applies when your app reaches for resources of a user other than the one who installed it, and that user hasn't authorized shared access permissions. The Zoom API response is:

```json
{
  "code": 403,
  "message": "authenticated user has not permitted access to the targeted resource"
}
```

The resolution happens on the user's side. Direct them to turn on shared access permissions in their Zoom settings. The Zoom Help Center has user-facing instructions at https://support.zoom.us/hc/en-us/articles/4413265586189.

**Q: We pull participant data from Zoom after events, and some outside guests have an email address while others don't. Why the inconsistency?**

The Zoom API shows an external participant's email only in certain cases. The first is when the participant typed in their email while registering. The second is when the host supplied it, through a calendar integration, an authentication exception or a breakout room assignment. The third is when a CSV was imported for webinar panelists or attendees. A guest who fits none of these won't have an address displayed, which would explain the gaps in your data.

**Q: Failed calls to the Zoom API only hurt my own app's results, don't they? Zoom doesn't care how many errors I generate?**

It does care. According to the Zoom plugin's API Architecture guide, Zoom may disable an app whose error-to-request ratio stays consistently high, meaning that a large share of its calls keep failing. The risk comes from a sustained pattern of errors, and the consequence could be losing the app. The guide's advice is to build robust error handling and graceful retry logic into any Zoom API integration.

**Q: First time calling the Zoom REST API. Is it true every request needs the access token in a header, with no exceptions?**

Yes. The Zoom plugin's guide states that all API requests require a Bearer token, sent in the Authorization header in this form:

```
Authorization: Bearer {access_token}
```

Replace `{access_token}` with your token and keep the word `Bearer` in front of it. The rule is the same whether you are fetching a user, listing recordings or setting up a meeting. For the complete authentication implementation, the plugin points to its Authentication Flows document and its zoom-oauth skill.